# The four stages of an SSH remote session in Claude Desktop on 3P

An SSH remote session in Claude Desktop on third-party (3P) is a Code session split across two machines. The interface stays in Claude Desktop on the user's device, and the Claude Code engine runs on a host reached over SSH. The feature requires Claude Desktop 1.40609.0 or later and is off until hosts are allowed with `sshHostAllowlist`.

**Connect.** Claude Desktop opens a connection to the host that the user picked, using either the device's OpenSSH client or its own built-in SSH client. The host's entry in the device's `~/.ssh/config` is applied. If the host wants a password or a one-time code, the prompt appears in the app.

**Deploy.** Two components land on the host: a remote server and the Claude Code engine. Both go under `~/.claude/remote/` in the SSH user's home directory. Claude Desktop copies no AWS, Azure, or Google credential files to the host.

**Run.** The remote server starts the engine with the policy from the organization's managed configuration, plus the inference credential that Claude Desktop passes, if it passes one. From then on the work happens on the host. Each file read, edit, shell command, and git operation executes there, in the working directory that the user chose on that machine.

**Stream.** Permission prompts show up in Claude Desktop on the device. The engine pauses on the host until the user answers.

The engine can keep running on the host while Claude Desktop is disconnected.